Every time a customer of a veterinary-clinic scheduling product clicks "Ask the assistant", the Java backend rebuilds the whole helper from scratch, with its name, model and instructions, and only then starts work. Claude Managed Agents splits that job in two. Step one creates an agent, a reusable and versioned object that holds the model, system prompt and tools. Step two starts a session that refers to the agent. Both calls live under `client.beta()` in the Java SDK:

```java
// Setup, run once; store agent.id()
var agent = client.beta().agents().create(AgentCreateParams.builder()
    .name("Clinic Assistant")
    .model(BetaManagedAgentsModel.of("claude-opus-5-6"))
    .system("You help maintain clinic scheduling code.")
    .build());

// Per request
var session = client.beta().sessions().create(SessionCreateParams.builder()
    .agent(agent.id())
    .environmentId(environment.id())
    .build());
```

A session needs an agent that already exists. In production the agent call belongs in setup, and the click handler only creates sessions with the stored ID. Here `environment` is an environment created earlier.